A recruiting tool sends Claude to read company career pages. Its developer escapes the page's body text before showing it in an operator dashboard, but passes tab titles and the names of downloaded files straight through, reasoning that those come from the browser.

They come from the page too. With the browser toolset in the Claude Python and TypeScript SDKs (beta), where a driver operates the browser and returns results to Claude, everything a page returns counts as untrusted. The list covers page text, screenshots, console entries, network entries, tab titles, and download names. Her dashboard should give titles and file names the same suspicion as body text.

The same care applies when her `confirm` callable, the approval callback that the SDK calls before a call runs, asks a person. The URL and the call's input can carry page text, so she escapes every character outside printable ASCII first.